**Q: I'm porting code to Claude Fable 5. Some calls switch thinking off, some set a thinking token budget, and one starts the assistant's reply for it. Which of these survive?**

None of the three. On Claude Fable 5 and Claude Mythos 5, adaptive thinking is the only thinking mode, and it's always on.

- Turning thinking off with `thinking: {"type": "disabled"}` isn't supported.
- Manual extended thinking budgets, written as `thinking: {type: "enabled", budget_tokens: N}`, return a 400 error.
- Assistant prefill, where you supply the opening of the assistant's reply, also returns a 400 error.

Remove the disabled setting, the budgets and the prefilled assistant text from your requests before pointing them at `claude-fable-5` or `claude-mythos-5`.